**I'm new to the Compliance API. When I list saved Claude instructions for our Enterprise organization, I get far fewer people than we have members. How do I get everyone, or just a few specific people?**

The short list is the default behavior of the beta endpoint `GET /v1/compliance/organizations/{org_uuid}/user_preferences`, which is limited to Claude Enterprise organizations. It includes only members who set at least one of `conversation_preferences` or `cowork_global_instructions` and whose instructions are not withheld. Withholding applies after certain domain claims and personal-account moves.

Add `include_unset=true` to list every current member. Values that are unset or withheld then come back as `null`.

For specific people, pass up to 10 user IDs in `user_ids[]`. That filter narrows either the default list or the `include_unset=true` list.